**Which plugin server connections survive a change**

A live connection to a plugin's Model Context Protocol (MCP) server stays open in Claude Code through two events, as long as that server's configuration is unchanged. One event is an Agent SDK application replacing the session's MCP server list without naming the plugin servers; leaving them out of the new list does not disconnect them. The other event is a plugin reload, during which Claude Code preserves the existing connections of servers with the same configuration as before.